**Code review: streaming a Claude Managed Agents session in Java**

The submitted code uses the Anthropic Java SDK's `client.beta()` API. `sendUserMessage` is the author's own wrapper around `events().send(...)`.

```java
sendUserMessage(session.id(), "Review the auth module");
var stream = client.beta().sessions().events().streamStreaming(session.id());
for (var event : stream) {
    if (event.isSessionError()) break;
}
```

**Line 1: the send comes too early.** Anything the session emits before the stream opens is not delivered on that stream. Open first, then send.

**Line 2: the stream is not managed as a resource.** `streamStreaming(session.id())` is the right call for the session's SSE (server-sent events) feed, but it should be declared in a try-with-resources header.

**Line 3: check the build file.** Looping directly over the stream works from Java SDK 3.3.0 onward, so confirm that `com.anthropic:anthropic-java` is at least that version.

**Line 4: the exit condition is wrong.** An error event is no reason to stop, since the session's work can stay open afterward. A terminated event is one.

Suggested shape:

```java
try (var stream = client.beta().sessions().events().streamStreaming(session.id())) {
    client.beta().sessions().events().send(session.id(), EventSendParams.builder()
        .addEvent(BetaManagedAgentsUserMessageEventParams.builder()
            .addTextContent("Review the auth module")
            .build())
        .build());

    for (var event : stream) {
        if (event.isSessionError()) {
            System.out.println("\n[Error]");
        } else if (event.isSessionStatusTerminated()) {
            break;
        }
        // add message, tool-use and idle handling
    }
}
```